A tight token budget might tempt a developer to turn thinking off for Claude Opus 5. That choice opens the door to two occasional defects in visible output, namely a tool call typed out as text and stray internal XML tags. The main mitigation for both is simply not to disable thinking. Cost can still come down, because for similar spend most tasks go better on Claude Opus 5 when thinking stays on and the amount of it is reduced. The setting that does this is a lower effort level, such as `low`.